Prefix matching is the rule behind Claude API prompt caching. The prefix is the leading portion of a request, and it is compared byte for byte. A change to any byte, at any position in that prefix, invalidates everything that comes after the change. The size of the edit doesn't matter, so a single altered character counts just as a rewritten paragraph does.